Legal hold is step 8 of the `/matter-intake` skill in the litigation-legal plugin (anthropics/claude-for-legal). The step first asks whether a hold has been issued for the matter. If it has, the intake records the issue date, the scope and the custodians as a list of names. It also sets a next refresh date, which defaults to six months from issuance and is adjusted per matter. The user is invited to share the hold notice if one was issued.